**`TUNNEL_ID` and `ANTHROPIC_WORKSPACE_ID` are commented out in our rotation script. Uncomment both?**

Only where the condition fits, and each variable has its own. When you re-run the setup component to rotate the token of an MCP tunnel on Claude Platform (research preview, Docker Compose, programmatic access):

```bash
# export TUNNEL_ID=tnl_...   # set only if you set it during install
# export ANTHROPIC_WORKSPACE_ID=wrkspc_...   # if your rule is workspace-scoped
```

`TUNNEL_ID` mirrors your install. If you exported a `tnl_...` value back then, export it now; if you didn't, leave it unset. `ANTHROPIC_WORKSPACE_ID` depends on the Workload Identity Federation rule and is set when that rule is scoped to a workspace. By contrast, `ANTHROPIC_FEDERATION_RULE_ID`, `ANTHROPIC_ORGANIZATION_ID` and a fresh `ANTHROPIC_IDENTITY_TOKEN` are part of every rotation.